According to `planning-goals`, a shopping agent skill in Anthropic's anthropics/commerce-agents repository, five facts shape a plan: the goal, who it involves, where it happens, when it must be ready, and the budget. Claude is told to take whichever of these the request and the customer profile supply. For each missing fact, it is to build on a stated round-number assumption, such as "sized for two" or "no budget given, so mid-range picks", which the customer can correct in a word.